An IT administrator gets a ticket from a Windows developer: a permission mode that a teammate uses is missing from her picker when she starts a WSL session in Claude Desktop.

The mode is `dontAsk`. The mode selector in the **Code** tab (Claude Code) lists it for a new local, SSH, or WSL session when `permissions.defaultMode` is set to `dontAsk` in one of these places:

* server-managed settings
* the computer's managed settings; on Windows, keep WSL sessions on before adding a managed settings file
* `~/.claude/settings.json`, for a local session

Since her session is WSL, the administrator uses one of the first two. Versions matter too: `dontAsk` needs Claude Desktop v18.57950.0 or later in a WSL session, and v5.11492.0 or later with a third-party provider such as Amazon Bedrock.